Maintaining a monorepo, Elena notices that after Claude moves into `packages/api`, later commands sometimes run there and sometimes don't. She would like to know the rule, or else have the move never stick.

In Claude Code's main session, a `cd` that Claude runs with the Bash tool carries over to later Bash commands only when three conditions hold. The command exited 0, it wasn't left running in the background, and it ended inside the project directory or an additional working directory. A command that changes directory and then exits with an error leaves no carry-over.

If Elena prefers that directory changes never carry over between Bash commands, she can disable the behavior by setting this environment variable:

```
CLAUDE_BASH_MAINTAIN_PROJECT_WORKING_DIR=1
```